**`relay authenticated` appearing over and over**

`relay authenticated` is repeated in the log of a tunnel client that a Claude Enterprise MCP tunnel refused at its limit, while the client waits. To confirm that capacity is the cause, search for `relay reports this tunnel at capacity`. The client writes that line only during about the first minute of waiting, so pull the log with no `--since` option. One Helm exception applies: when the line is older and comes from a pod whose `READY` column shows `2/2`, nothing needs to be done.